An OTLP endpoint that is too slow for the Claude API's delivery timeouts (a TLS handshake within 5 seconds, response headers within 5 seconds, 10 seconds overall) is the likely cause of the OpenTelemetry delivery error "Timeout". Trouble with TLS, such as an issue with the endpoint's certificate, corresponds to "TLS failure". If the API can't connect to the endpoint, expect "Connection failure". All three are retried later, a limited number of times.